An online bookshop generates product descriptions with a Ruby script that has never mentioned thinking in its requests. On Claude Opus 4.8, that meant the model did no thinking. The developer is preparing a switch to Claude Opus 5 and assumes the unchanged request will behave the same way.

The default differs between these versions. On Claude Opus 5, thinking is on by default: leaving `thinking:` out of `client.messages.create` runs adaptive thinking, exactly as if `thinking: { type: "adaptive" }` had been sent. On Opus 4.8 and Opus 4.7, the same omission meant no thinking.

Before switching, she checks how the script reads replies in the Anthropic Ruby SDK, because `.text` raises `NoMethodError` on a thinking block. The guard `block.type == :text` handles that. Claude Opus 5 also accepts `{ type: "disabled" }`, provided effort is `high` or lower.